**Code review: a resume check that treats every type as a token**

A pull request adds support for Resumable Messages, the beta feature of the Claude Messages API (header `resumption-2026-10-08`) that lets an application resume a paused turn. The Python helper reads the response as a parsed JSON dictionary:

```python
def can_resume(response):
    resumption = response["stop_details"]["resumption"]
    return resumption["type"] != "unavailable"
```

**Comment 1: test for `available`.** The function assumes there are two types. There is a third: at a refusal, the type can be `available_on_other_model`, which belongs to the fallback path where a different model takes over the refused turn. New types can also be added. The suggested replacement also tolerates a missing field:

```python
def can_resume(response):
    resumption = response["stop_details"].get("resumption") or {}
    return resumption.get("type") == "available"
```

**Comment 2: give refusals their own branch.** When `stop_reason` is `refusal`, the caller must not execute the tool calls in that response. Route it to the refusal and fallback procedure for Resumable Messages.

**Comment 3: `False` does not always mean the turn is finished.** A response can stop at `max_tokens`, `server_timeout` or `pause_turn` and carry no token. Such a turn can still be continued, and the Resumable Messages troubleshooting guidance describes how, along with fixes for requests that fail. The caller should branch on `stop_reason` before closing the turn.

**Comment 4: check the combinations.** Resumable Messages has specific rules for the SDK, tools, message threads and the Message Batches API. Tools show why they matter: at a `tool_use` stop, earlier responses of the same turn may also contain tool calls, so reading only the last response can miss some.